A homework helper for chemistry students suddenly lost track of an entire study session. Tracing it, the developer finds that her cleanup code deleted the history after a reply whose summary block was empty.

Threshold compaction (the `compact_20260112` edit, beta header `compact-2026-01-12`) normally returns a `compaction` block with the summary in `content`. When no summary is generated, `content` is `null`, shown as `None` in the Python SDK. The Messages API ignores such a block, and nothing has been compacted. The original messages are still the only record of the conversation, so they have to be kept and sent.

Her cleanup should check for real summary text before removing anything. She could also drop the cleanup altogether: leave all messages in the list, append each response's content, and let the API ignore what precedes a `compaction` block that does hold a summary.